**What Terraform reports about an organization webhook**

Nine read-only values describe an Anthropic organization webhook endpoint in Terraform. The creation time and last change time are `created_at` and `updated_at`, each formatted as RFC 3339. The short label is `name` and the notes are `description`, and either one holds an empty string if no value was supplied. The other five are `id`, `url`, `enabled_events`, `state` and `disabled_reason`. All of them belong to `anthropic_beta_organization_webhook`, a data source in the public beta Anthropic Terraform provider.